Claude Cowork is "built for the work, not just the answer," in the words of Anthropic's Claude Cowork product guide. The guide sets it against most AI tools, which it calls conversational. With those tools, a user asks a question in a chat window and gets an answer back, while turning that answer into a deck, a doc, a spreadsheet or a sent email remains the user's job.